**Claude Code asked whether to use my API key, I said no, and now it never asks again. How do I change my answer?**

In interactive mode, Claude Code asks a single time whether to approve or decline the key in `ANTHROPIC_API_KEY`, then remembers what you chose. To reverse the decision, open `/config` and flip the "Use custom API key" toggle.

If the toggle is missing, check your environment: it's shown only while `ANTHROPIC_API_KEY` is set.

Non-interactive mode behaves differently. When you run Claude Code with `-p`, the key is always used if it's present, so your earlier decline doesn't keep it out of scripted runs.